**Could a user slip past our Inference hooks checks just by having a very long conversation?**

Yes, if your stack rejects large bodies and failure handling is set to **Allow the request**. Inference hooks (Claude Enterprise only) send transcripts to your AI security server untruncated. The model's context window keeps bodies under about 10 MB in practice, but the protocol allows up to 64 MiB.

Common defaults are far lower: nginx `client_max_body_size` is 1 MB and Express `express.json()` is 100 kB. A rejected body counts as a webhook failure, and under **Allow the request** the oversized prompt reaches the model uninspected. Raise the limit at both the proxy and the application so that bodies up to 64 MiB are accepted.